**`PresentationExtension` (anthropics/commerce-agents)**

`PresentationExtension`, in `commerce_common/presentation.py`, is what a developer builds to add a vertical-specific UI component to a commerce agent, according to the commerce-ui-tools skill of the commerce-builder plugin. It holds these parts:

- the tool description and `input_schema`, which the model sees;
- the `payload_model`, which validates the same shape;
- the `component` name, the string the host renders;
- the enrich hook, through which the server joins facts from records that tools returned in the session.